**Does it matter which block in a batch is marked?**

Say Claude asks for a click, some typing and a screenshot in one computer use turn, forming a batch. Marking the first `tool_use` block, or a `tool_result` block in the middle, gives the same outcome as marking any other block of that batch: the prompt caching breakpoint applies where the batch ends. Caching the tool definition works differently, because there the marker goes on the entry itself and nowhere else in the definition. The marker in question is `cache_control`, and the entry is `computer_toolset_20260801`.